How does an agent get from research findings to a finished Word file? A freelance developer building a document tool had been hand-coding one fixed template and filling in its blanks, and she wanted to see a different approach in working code.

The Resume Generator demo for the Claude Agent SDK, in the anthropics/claude-agent-sdk-demos repository, does it in two steps after its web research is complete. It first generates a JavaScript file that creates the resume using `docx`, a library for Word document generation. It then executes that script, and running the script is what produces the `.docx` file. She can see the result by running:

```bash
npm install
npm start "Person Name"
```

The 1-page resume ends up at `agent/custom_scripts/resume.docx`.